In a Zoom Virtual Agent web embed, four calls are off limits before SDK initialization: `show`, `hide`, `open` and `close`. More generally, calls to the SDK should wait for readiness, which can be established in either of two ways:

```
zoomCampaignSdk:ready
waitForReady()
```

Both rules are listed as hard guardrails in a skill from the partner-built Zoom plugin for Claude, published in Anthropic's knowledge-work-plugins GitHub repository. That skill is `virtual-agent/web`, titled "Zoom Virtual Agent SDK - Web".